Who verifies the callback's `state` and `iss`, and who validates the ID token and its signature, when an authentication library handles Sign in with Claude (beta)? Possibly no one, if you substituted your own token request for the one that the library ships with. A library might then leave out these checks, which are Steps 2 and 4 of the flow, and your app has to perform them itself. One library that behaves this way is NextAuth.js v4.